**RNA plus protein, RNA plus ATAC, ATAC alone: which scvi-tools model for each?**

The decision tree in the scvi-tools skill of Anthropic's bio-research plugin gives one model per case under its multi-modal branch. CITE-seq data, which pairs RNA with protein, goes to totalVI, with steps in `references/citeseq_totalvi.md`. Multiome data, which pairs RNA with ATAC, goes to MultiVI, covered in `references/multiome_multivi.md`. Data that is scATAC-seq only goes to PeakVI, covered in `references/atac_peakvi.md`. The skill's model guide describes totalVI's main uses as multi-modal integration and protein denoising, MultiVI's as joint modality analysis, and PeakVI's as chromatin accessibility analysis.